Most questions at a laundromat's help kiosk are tiny, such as "Is dryer 4 free?" A few are harder, like sorting a mixed load of wool and cotton. The developer gave Claude Haiku 4.5 a reasoning allowance for the hard ones and expected the easy ones to skip it. Yet reasoning precedes even the dryer answer.

This is normal for extended thinking, the mode set with `thinking={"type": "enabled", "budget_tokens": 4000}` on the Messages API. With it on, Claude Haiku 4.5 thinks at the start of each assistant turn, whether or not the request is hard. The budget is a target that Claude can stop well short of, and short tasks can start near the 1,024-token minimum.

Extended thinking is deprecated. On a model that accepts adaptive thinking, the recommended approach is adaptive thinking, with effort controlling depth and cost.